**Must the `agent` argument to `sessions.create` be a plain ID string? That's the only form I've seen in Claude Managed Agents examples.**

No, the string is one of three accepted forms in Claude Managed Agents (beta). An agent ID string starts the session on the agent's latest version. An object with `type: "agent"` pins the session to a version that you name. An object with `type: "agent_with_overrides"` changes parts of the agent's configuration for that one session. Here are the three in the Python SDK:

```python
agent=agent.id

agent={"type": "agent", "id": agent.id, "version": 1}

agent={
    "type": "agent_with_overrides",
    "id": agent.id,
    "model": {"id": "claude-sonnet-5-6"},
}
```

Whichever form you choose, `client.beta.sessions.create` also needs `environment_id`. The C# and Go SDKs spell the parameter `Agent`.